Establishing a connection in the way that a particular transport requires, framing messages and handling authorization are all part of moving data between a client and a server in the Model Context Protocol (MCP). A developer who wants to know where these communication mechanisms and channels are defined should look to the transport layer, not to the data layer, which deals with message structure and semantics.